**Q: We run Claude Code from scripts with `-p`, so nobody is watching a terminal UI. If our telemetry header script breaks, where would we even see it?**

Look at stderr. In non-interactive mode with `-p`, a failure of the `otelHeadersHelper` script, which provides OpenTelemetry export headers, is printed there in place of the terminal notification:

```text
otelHeadersHelper failed (OpenTelemetry export headers unavailable): <error>
```

The wording differs from the interactive notification, which begins `otelHeadersHelper failed; telemetry is not being exported.` The cause is the same in both modes: the script failed or printed output that doesn't meet its requirements. While it keeps failing, exports fail and your telemetry backend receives nothing from the session.